Out of the box, Claude Code completes file paths typed after `@` by means of fast filesystem traversal. In a large monorepo, project-specific indexing may give better results, for example a file index that was built in advance. To have such an index drive the autocomplete, give Claude Code a command of your own through the `fileSuggestion` setting. That command then provides the paths in place of the built-in suggestion, which stays in use as long as the key is unset.